To paste a `/btw` answer into another place without losing its formatting, Claude Code 2.1.163 added a shortcut labeled "c to copy", which copies the answer to the clipboard as raw markdown. The same release covered a second need: seeing which plugins are installed. A user can view them all, or narrow the view to enabled or disabled ones with the `--enabled` and `--disabled` filters. The command for this is `/plugin list`:

```
/plugin list --disabled
```